**Checking what exported spans contain**

To find out what the spans sent to a telemetry destination contain, look for one of two strings: "metadata_only" or "content". These are the available values of the attribute that the Anthropic Terraform provider uses for this setting. It is read-only, has the type String, and appears on each item of the `anthropic_telemetry_destinations` data source under the path `items.traces.content_mode`.

```
items.traces.content_mode (String)
Available values: "metadata_only", "content"
```